After relaunching a museum's website, a freelance developer needs to check which new pages search engines have recorded and to send in the fresh list of pages. She is willing to have an assistant help, but she does not want anything submitted before she has looked at it.

SEO by Markifact, a plugin in the Claude marketplace, describes both the capability and the safeguard. Its listing says that Markifact's SEO MCP, the component behind the plugin, inspects indexing, meaning whether pages have been recorded by a search engine. It also submits sitemaps, which are lists of a site's pages, and URLs. On control, the listing states: "Every change waits for your approval." By that description, a change for the museum's site would be held until the developer approves it.